**Planning table columns for a job log**

Amara, a data analyst at a publishing house, records every label change made to jobs in a self-hosted environment. She wants columns for which session a job belongs to, its status and its timing, and needs to know what the reply contains.

The beta Claude API endpoint Update Work Item (`POST /v1/environments/{environment_id}/work/{work_id}`) returns a `BetaSelfHostedWork` object, which represents one unit of work. In the example response, `type` is "work", `state` is "queued", and `data` holds an `id` with `type` "session". The full example, with placeholder values, shows her the field names:

```json
{
  "id": "id",
  "acknowledged_at": "acknowledged_at",
  "created_at": "created_at",
  "data": {"id": "id", "type": "session"},
  "environment_id": "environment_id",
  "latest_heartbeat_at": "latest_heartbeat_at",
  "metadata": {"foo": "string"},
  "secret": "secret",
  "started_at": "started_at",
  "state": "queued",
  "stop_requested_at": "stop_requested_at",
  "stopped_at": "stopped_at",
  "type": "work"
}
```